A finance analyst is about to spend two weeks making an AI helper for a reporting chore, unaware that a group in another department may have made nearly the same thing. Cox Communications has a simple habit aimed at this kind of duplication. Eric Pace, its Head of AI, described it to Anthropic in a Q&A published June 25, 2026: "We bring people together and say, before you build the thing, go talk to the team that already built it, and you can both use it." Pace gave this as part of his answer on keeping AI work at a company of 15,000 colleagues from breaking into disconnected projects. Applied to the analyst, the step comes before any building: find the team with the existing tool, talk to them, and share it.